Just 3-4 bullets and a single attendee make up the prep for a quick check-in with a small account, a level named Minimal. One step up, a routine call with a mid-market customer gets abbreviated research on the account together with research on the key attendee, a level named Standard. Claude takes both settings from the briefing guide of the weekly-prep-brief skill, which ships in the Common Room plugin within Anthropic's knowledge-work-plugins repository.